**Q: Zoom Meeting SDK, Windows, AI Query. Which callbacks tell me its state?**

Four callbacks on `IMeetingAICompanionQueryHelperEvent` report the state of AI Query, the AI Companion feature that answers questions about meeting content:

- `onQueryStateNotSupported()` means the meeting doesn't support AI query. It takes no arguments.
- `onQueryStateSupportedButDisabled(IMeetingEnableQueryHandler*)` means query is supported but disabled.
- `onQueryStateEnabledButNotStarted(IMeetingStartQueryHandler*)` means query is enabled and ready to start.
- `onQueryStateStarted(IMeetingSendQueryHandler*)` means query is active and questions can now be sent.

The last three each pass a handler pointer whose type matches the next step: an enable handler while the feature is disabled, a start handler while it is enabled but not started, and a send handler once it is active.